**Pairing session: two engineers write the token request for a Compute Engine job**

Priya and Marek are wiring a Compute Engine job to the Claude API with Workload Identity Federation, in which a Google-signed identity token is exchanged for a Claude API access token.

**Marek:** Where does the Google token come from?

**Priya:** From the metadata server, called from inside the workload. It returns a signed token on demand.

```text
GET http://metadata.google.internal/computeMetadata/v1/instance/service-accounts/default/identity?audience=https://api.anthropic.com&format=full
Metadata-Flavor: Google
```

The second line is a header that goes with the request.

**Marek:** How did you choose the `audience` value?

**Priya:** It's the audience we intend to register with Anthropic, `https://api.anthropic.com`.

**Marek:** And `format=full`? I'd be tempted to cut it.

**Priya:** Leave it in. That parameter makes the response carry the `email` claim, and our federation rule, the Anthropic-side object that says which tokens are accepted, is going to match on it.

**Marek:** So the rule checks the email address and we're done.

**Priya:** It checks two claims. `email` is the service account address that people can read. `sub` is the account's opaque numeric unique ID. The rule should match both.

**Marek:** Is there a way to get a token without typing that URL?

**Priya:** The gcloud CLI prints one:

```bash
gcloud auth print-identity-token \
  --audiences="https://api.anthropic.com" \
  --include-email
```

Note the plural: the flag is `--audiences`, while the URL parameter is `audience`.